**What can appear before a suggested connector is added in Cowork**

A Cowork user who accepts a connector from a chat suggestion, or chooses one on the suggested-connectors card, may meet a prompt before the connector is added. Claude Desktop put those prompts on these two paths in v2.7032.0, dated 2026-09-22. One concerns consent for health data and the other concerns work accounts: they are the health-data consent dialog and the Microsoft 365 work-account notice.